Five parameters at five values each produce 3,125 combinations, which shows how quickly a parameter sweep on a CAD model grows. For that reason Claude is instructed to show the engineer the count, along with the chosen parameters, their ranges and the step or sampling strategy, and to wait for an explicit yes before generating anything. The rule comes from design-space-explore, a Claude for Manufacturing skill that regards producing 200 unrequested variants as the obvious failure.